A binary sitting in `/workspace` or `/tmp` can be anything the agent wrote there, so granting it network access is unsafe; only binaries under read-only paths belong in a ceiling. Shells and interpreters should also stay off the list unless running that program is the task itself, since access passes from a listed program to each program it launches. These cautions about OpenShell network rules appear in the openshell-policy quickstart of anthropics/claude-quickstarts, where a ceiling is the signed maximum of an agent's network access.